**Questions and answers: logins and profiles for Terraform at a terminal**

These answers apply to the Anthropic Terraform provider (`anthropics/anthropic`, beta) on the Claude API, used with the `ant` CLI, which keeps logins in named profiles.

**What should I authenticate with on my own machine?**
Sign in with `ant auth login`. An API key is for the case where neither a login nor a Workload Identity Federation profile works. A plain login acts in one workspace, which is what Managed Agents resources such as `anthropic_beta_agent` need.

**I logged in to my existing `admin` profile with `--base-url https://api.anthropic.com`. Is the base URL now correct?**
Not necessarily. An existing profile retains the base URL it was first logged in with. After the `org:admin` login, run:

```sh
ant profile set base_url https://api.anthropic.com --profile admin
```

**`terraform destroy` failed on a federation resource under my plain login. Was it deleted already?**
The error doesn't tell you that. A login or federation profile lacking `org:admin` is unable to see service account or federation resources. Any plan, apply or destroy that gets to one stops, and the resource remains in state.

**Can I drop the resource from state and move on?**
No, `terraform state rm` is the wrong way to clear this error. Supply an `org:admin` credential to the provider block that manages the resource and run a new plan. If something is truly gone, the plan offers to create it.

**How do I supply that credential while keeping my workspace login for agents?**
When the workspace already exists, add a second provider block with `alias = "admin"`, `organization_id` and `profile = "admin"`, and put `provider = anthropic.admin` on each organization resource and data source.